# Troubleshooting: Three Common Mistakes in the Windows Zoom Video SDK

The video-sdk skill of the partner-built Zoom plugin, in Anthropic's knowledge-work-plugins repository, lists three common mistakes in the Windows (C++) Zoom Video SDK. A callback here is a method of the app's delegate, its `IZoomVideoSDKDelegate` implementation, and `sdk` is the root SDK object.

**Symptom: an error when subscribing to a new user's video.** An app subscribes to someone's video through that user's canvas, using `user->GetVideoCanvas()->subscribeWithView(hwnd, aspect, resolution)`. Making that call in `onUserJoin` is too early, since the video is not ready. Move it to the video status callback and check that video is on:

```cpp
void onUserVideoStatusChanged(...) {
    if (user->GetVideoPipe()->getVideoStatus().isOn) {
        user->GetVideoCanvas()->subscribeWithView(hwnd, ...);
    }
}
```

**Symptom: callbacks never fire.** The cause that the skill names is a missing Windows message pump. Following `sdk->joinSession(context)` with `while (true) { Sleep(100); }` processes no messages. Replace the idle loop with this one:

```cpp
while (!done) {
    MSG msg;
    while (PeekMessage(&msg, NULL, 0, 0, PM_REMOVE)) {
        TranslateMessage(&msg);
        DispatchMessage(&msg);
    }
    Sleep(10);
}
```

**Symptom: your own camera changes when you meant to reach a remote user.** Helpers, the per-feature objects such as the video helper, control only your own streams. Calling `sdk->getVideoHelper()->startVideo()` starts your camera, and `stopVideo()` stops it. A remote participant's video is reached through that participant's canvas:

```cpp
remoteUser->GetVideoCanvas()->subscribeWithView(hwnd, ...);
```